**Q: If I set `max_items = 0` on `anthropic_beta_claude_tag_slack_channels`, that means no limit rather than zero results, doesn't it?**

It does. In this data source of the Anthropic Terraform provider, which lists a Slack workspace's Claude Tag channels, `max_items` is an optional Number giving the maximum number of items to fetch. A value of 0 is treated the same as leaving the argument unset: all items are fetched. To cap the fetch, give it a count:

```hcl
data "anthropic_beta_claude_tag_slack_channels" "some" {
  slack_workspace_id = "T0123ABCD"
  max_items          = 10
}
```

This example fetches at most 10 channels into `items`. Remove the `max_items` line and every channel is fetched.